**Q: I'd like to see the version records for my Bedrock memory store from Go. I expected something like `Memories.Versions.List(ctx, memoryID, ...)`, the way agents have `Agents.Versions.List`. What's the real call?**

In the Anthropic Go SDK (anthropic-sdk-go), it is the beta method `client.Beta.Bedrock.MemoryStores.MemoryVersions.List`. The service hangs off `MemoryStores`, and its positional string argument is the store's ID, `memoryStoreID`, not a memory ID.

```go
// params is an anthropic.BetaBedrockMemoryStoreMemoryVersionListParams
page, err := client.Beta.Bedrock.MemoryStores.MemoryVersions.List(ctx, memoryStoreID, params)
if err != nil {
	return err
}
```

It lists the memory versions of that store by sending `GET /v1/memory_stores/{memory_store_id}/memory_versions`. The third argument is an `anthropic.BetaBedrockMemoryStoreMemoryVersionListParams` value. Results are cursor-paginated, with the return type `(*pagination.PageCursor[anthropic.BetaManagedAgentsBedrockMemoryVersion], error)`.